Autotrader Private Seller Exchange (PSX) is a Cox Automotive product that powers peer-to-peer vehicle sales between consumers. It uses Claude to generate descriptions for used vehicle listings automatically, combining the seller's input with verified vehicle data. Human review and editing remain part of the process to ensure quality and accuracy. Anthropic's case study says that this lets private parties market their vehicles more effectively while marketplace trust is maintained.